Some failures from Claude have no counterpart in `LanguageModelError`, the error type of Apple's Foundation Models framework. A Swift app that uses Claude as a server-side model through the Claude for Foundation Models package receives those provider errors as `ClaudeError`. Because the cases can be matched by name, the app can send each one to its own product flow. The package is in beta, and its APIs may change before general availability.

```swift
let session = LanguageModelSession(model: model) // model is a ClaudeLanguageModel
do {
  let response = try await session.respond(to: "Plan a trip to Tokyo.")
  print(response.content)
} catch ClaudeError.missingCredential {
  // Product flow: prompt for an API key.
} catch {
  // Framework and transport errors.
}
```